A front-end developer has set Claude Code to run her code formatter automatically, but it runs after everything Claude does: reading a file, running the tests, listing a folder. She wants it to run only when code has been edited.

Her automation is a Claude Code hook, a user-defined shell command that runs at a specific point in Claude Code's lifecycle. It is attached to the `PostToolUse` event with nothing to filter it, and a hook without a matcher fires on every occurrence of its event. The fix is the `matcher` field, which narrows down when the hook fires. For `PostToolUse`, the matcher filters on tool name, so she adds this line beside the inner `hooks` array in her settings file:

```json
"matcher": "Edit|Write"
```

The formatter then runs after file edits instead of after every tool call.